`IZoomVideoSDKChatHelper` is the chat messaging helper of the Zoom Video SDK for Windows, obtained from the SDK object's `getChatHelper()`. The Zoom plugin's Windows API reference lists four methods for it. `sendChatToAll(message)` broadcasts a message, and `sendChatToUser(user, message)` sends a private one. `canChatMessageBeDeleted(msgId)` returns a `bool` that checks delete permission, and `deleteChatMessage(msgId)` deletes the message. The two send methods and the delete method return `ZoomVideoSDKErrors`.